One Claude API application is slow overall because thinking makes up the bulk of its output. Another shows nothing on screen at the start of each reply. Less thinking can help in both cases, in different forms. The second application can try skipping thinking up front. The first can remove thinking entirely, which of the trades available for that wait gives up the most capability. Both forms are grouped under the lever named thinking off.